**Q: On my commute Claude's voice gets all stuttery and drops out, and yesterday it went silent altogether. What should I check?**

Those are two symptoms with partly different checklists.

When spoken replies in voice mode are choppy or cut out, start with your internet connection, because the feature works best on a stable one. Next, shut other apps that may be consuming a lot of system resources. Look at your battery as well: processing voice draws more power than text does.

When Claude stops answering in voice mode entirely, see whether you've reached your usage limits, which voice conversations count toward. Then exit voice mode and enter it again, and confirm that your connection is stable.